Code Review is a Claude Code feature that runs reviews on pull requests. On October 15, 2026, Anthropic announced that the feature was out of research preview and generally available. The announcement named two kinds of customer who could use it: Claude Team organizations and Claude Enterprise organizations. Anthropic summarized its purpose in one line: "Catch more bugs before they reach production."